An analyst covering industrial stocks has just received the valuation work and wants to know whether it is ready to be turned into charts. The initiating-coverage skill in Anthropic's financial-services repository sets four checks between Task 3 (Valuation Analysis) and Task 4 (Chart Generation). A price target must be determined. The valuation must use multiple methods, at minimum a discounted cash flow (DCF) analysis plus comparable companies. The DCF sensitivity table must be complete, and the comparable companies table must include a statistical summary. Task 4 depends on this work, since chart 28 draws on the DCF sensitivity matrix and charts 30 and 31 on the comparables data. Once the four items hold, he requests Task 4 himself, because the skill never chains tasks automatically.